Say a thread in Claude Code Projects (public beta) opened a pull request against the wrong branch and you set it straight. So that later cloud threads start with the fix, add one more request: ask Claude to remember what you just corrected. The correction then lands in project memory, the files of notes Claude keeps about the project, provided memory is turned on in claude.ai.